"Maximizing Value from Claude Code", Anthropic's on-demand webinar, recommends two habits for keeping context lean in a Claude Code session. The first is to quiet noisy commands, the ones that produce a lot of output. The second is to hand high-output jobs to subagents, separate agents that take on a job so that only the answer comes back to the session.